A single apostrophe goes in front of any cell beginning with `=`, `+`, `-`, `@`, a tab or a carriage return before that cell is written to CSV. The check covers values, verbatim quotes, locations, document names and column labels alike, so text taken from counterparty documents is not executed as a spreadsheet formula. This is the mandatory formula-injection defense applied by `grid-writer`, the file-writing worker of the `diligence-grid` cookbook in anthropics/claude-for-legal.